**Minutes: architecture meeting on calling Claude from our AWS workloads**

*Item 1, endpoint.* Lena reported that Amazon Bedrock splits Claude's APIs across two endpoints. The Messages API lives on `bedrock-mantle` at the path `/anthropic/v1/messages`, and that offering is named Claude in Amazon Bedrock. `InvokeModel` and `Converse` belong to `bedrock-runtime`, under the name Claude on Amazon Bedrock. Our prototype was written against the Claude API, and Claude in Amazon Bedrock keeps the same Messages API shape. Agreed: `bedrock-mantle`.

*Item 2, who operates inference.* Omar asked who runs the infrastructure. AWS manages it, and Anthropic's personnel cannot access it, an arrangement called zero operator access. An application, including a sensitive one, can therefore be built wholly inside the AWS security boundary. Authentication, billing and security boundaries are AWS-native.

*Item 3, the alternative.* Omar raised Claude Platform on AWS. It is a separate offering that Anthropic operates and that bills through AWS Marketplace. The group stayed with the AWS-managed option. If we later run agents on Amazon Bedrock, the product for that is Claude Managed Agents for Amazon Bedrock.

*Item 4, credentials.* The service runs continuously, so we want long-lived access. The recommended path, and the most secure long-lived one, is a Bedrock service role with AWS-managed keys. Once it is set up, Bedrock assumes the role on the developer's behalf whenever the API is called.

*Actions.*

- Omar, as AWS administrator, provisions the Bedrock service role.
- Omar grants the developers `iam:PassRole` on the service role ARN.
- Lena reads the Amazon Bedrock documentation on associating the role with requests.